Managing Claude Models on Google Cloud (Anthropic managed) with Terraform calls for a project and a workspace, set in the block of the beta Anthropic Terraform provider. Here the values come from declared variables:

```hcl
provider "anthropic" {
  platform             = "google_cloud"
  google_cloud_project = var.google_cloud_project
  workspace_id         = var.workspace_id
}
```

Claude Platform on AWS needs a region, an account and a workspace, given as `aws_region`, `aws_account_id` and `workspace_id`, and is selected with `platform = "aws"`.